**Reference note: the `scope_id` filter across TypeScript, raw HTTP and the `ant` CLI**

The Files API on Claude Platform can list just the files belonging to one Claude Managed Agents (beta) session. Every interface needs the same two inputs: the session ID and the `managed-agents-2026-04-01` beta header.

The session ID is supplied through a filter called `scope_id`. Use the string that `sessions.create()` gave you without altering it. It looks like `sesn_011CZx...`, and the API checks that prefix.

**TypeScript SDK.** The header goes in the `betas` option. Using the `client.beta.files` namespace is not enough, because that namespace does not attach the Managed Agents header by itself.

```ts
for await (const f of client.beta.files.list({
  scope_id: session.id,
  betas: ["managed-agents-2026-04-01"],
})) {
  console.log(f.filename);
}
```

**Raw HTTP.** Add the query parameter `?scope_id=<session_id>` to the list request and send this header:

```
anthropic-beta: managed-agents-2026-04-01
```

**`ant` CLI.** Both inputs become flags:

```
ant beta:files list --scope-id <session_id> --beta managed-agents-2026-04-01
```

A common question is whether every file operation for Managed Agents has to go through the SDK's `beta` namespace. It does not. The session-scoped list call sits on `client.beta.files` for one reason, which is to pass the `managed-agents-2026-04-01` header. Uploading a file and downloading a file both work on `client.files` as well, so a codebase that already uses `client.files` for those two operations can keep doing so and use the `beta` namespace for the filtered list.